**I lead an MCP working group and have a keen new contributor who can't even open pull requests yet. Whose area is getting them invited and set up?**

That falls under access and accounts, which is in scope for the Model Context Protocol (MCP) Infrastructure Working Group. The area covers organization invitations, team membership, permissions and account provisioning. Your case is named in the group's charter: the scope includes letting leads of MCP working groups invite contributors to the organization and manage access for their own groups, and it expressly covers contributors who cannot yet open pull requests. Two limits apply. The lead has to be authorized, and the access they manage is that of their own group.